An IT administrator at a foundry discovers that a scheduled data export stopped days ago without any alert, and she wonders whether anyone diagnosing a machine since then would have noticed. The `breakdown-to-next-report` skill in the Claude for Manufacturing plugin treats this as the expected problem: it says a scheduled export that silently stopped is the normal failure here. The danger is that a diagnosis built on a stale sensor window (the readings around the failure) or on stale maintenance history reads exactly like one built on current data. The skill therefore tells Claude to check the freshness of anything export-sourced, to say what it found, and to name the age of each source in the output. A technician reading the diagnosis sees how old each input is and can spot the stalled export there.